**`modelcontextprotocol/ext-auth`**

`modelcontextprotocol/ext-auth` is the GitHub repository where authorization extension specifications for the Model Context Protocol (MCP) land. Specifications enter it by pull request. The MCP Authorization Interest Group stewards the repository, and ext-auth drafts are among the items presented for feedback on the group's call and in its `#auth-ig` Discord threads. The repository is at `https://github.com/modelcontextprotocol/ext-auth`.